**Confirming that Claude Code picked up your `AGENTS.md`**

To find out whether Claude has actually read the `AGENTS.md` instructions in your repository, pick the method that matches your Claude Code version. From v2.1.280 onward, the file's path shows up in the list printed by `/memory`. Earlier releases left a directly read `AGENTS.md` out of both `/memory` and `/context`, so its absence from those lists proves nothing there. The workaround for those releases is to ask Claude to tell you the content of its project instructions.